**Q: What statuses can a rate have in Claude for Manufacturing?**

Every commercial rate in the plugin's rates file, headed `## Plant rates`, carries exactly one of four states. **Set in environment** holds the variable name only, and the value is read at run time. **Confirmed** holds the value, who gave it and the date, and it is written only after an explicit yes on the approval draft. **Placeholder** holds the value and its assumption, marked "not confirmed". **Not set** means there is nothing to price on, and the gaps list names the rate.

```markdown
- **Burden rate:** set in environment (MFG_BURDEN_RATE)
- **Labor rate:** confirmed 71.00/hr - given by Pat Doyle, 2026-10-02
- **Labor rate:** placeholder 62.00/hr - assumed from the FY25 budget, not confirmed
- **Downtime cost per hour:** not set - see gaps
```

The two labor lines are alternatives, since one rate never holds two states.